Joint confirm is the name of the check whose gates determine how an eval-driven Claude cost-reduction search concludes. There are two outcomes. If the confirm passes its gates, the configuration ships. If it fails them, the team gives an honest report of the best gated configuration, meaning the strongest setup that did pass its gates, and does not start searching again on the confirm's data. This is the overall stopping rule, separate from the rules for prompt rounds, effort cuts and the model×effort walk.